After updating Claude Desktop, a web developer at a state museum previews her exhibit page in the Code tab and finds the fonts and images from an outside server missing, while everything served from `localhost` loads.

Her agency uses Claude for Government, and the cause is **Allowed network hosts**, the list of hostnames that tools may reach. On Claude Desktop 6.6395.0 or later, the list also limits the Code tab's preview. Once the agency has saved a list at any level that applies to a member, previewed pages load content only from the listed hosts and `localhost`. An empty saved list counts too, which leaves only `localhost`. To restore the missing content, her administrator adds the outside server's hostname to **Allowed network hosts** on the **Config** page in the admin portal.